**AI/ML Training Rights in the Commercial-Legal Playbook**

The commercial-legal plugin in Anthropic's claude-for-legal repository learns a contracts team's negotiating positions through its cold-start-interview skill. Those positions form the playbook, which the skill stores in a practice profile, the configuration file the plugin reads when it reviews agreements. One clause receives unusually detailed treatment in that interview: AI/ML training rights.

The skill gives two reasons for the attention. It calls this clause the fastest-moving one in SaaS contracts right now. It also warns that every vendor has a default, which means a team that has taken no position will end up with whatever the vendor's default is.

A one-word stance does not solve the problem. According to the skill, answering "Hard no / case-by-case / don't care" once for the whole topic is not enough, because the plugin's review skill works through a seven-point sub-checklist and needs a playbook position for each point. The interview therefore asks about seven dimensions in turn:

1. Explicit training grants
2. Implicit grants via privacy-policy incorporation
3. Anonymization standard
4. Competitive contamination
5. Opt-out scope and durability
6. Output ownership
7. Downstream regulatory chain

Answers are recorded dimension by dimension in a section of the practice profile with this heading:

```
## AI/ML training rights
```

A team that objects to every form of training use can say so. The skill accepts "Hard no across the board" as a valid answer, with one condition on how it is written down: "it's seven hard nos, written explicitly, not one." Each dimension keeps its own recorded position even when all seven are the same.